**Writing a formatter for interim job output: what are the ingredients?**

*It's for Claude's async tools on the Messages API. The block already has `"status": "running"`, so can `content` be the raw log tail?*

Add two things to it. A progress update, meaning an extra running `tool_result` sent while the work continues, should carry the job ID and say in words that the work is still running. Beyond that, include only output that you haven't sent before. For example:

```text
Job 12: 120 of 228 tests done so far. FAILED test_login
```

Here `Job 12` identifies the work, `so far` shows it's unfinished, and the failure is new information. In the next update the job ID appears again, while `FAILED test_login` doesn't. Your formatter therefore needs to remember what has already gone out.